**Is `repository_limit_exceeded` in the Claude Tag API always about list length? My handler assumes so.**

No, the code (status `400`) comes with one of two messages, so read which one you got. The first is about length:

```text
a list to which the update adds an entry holds at most 1000 entries; `owner/*` in `repositories` grants a whole GitHub organization
```

Its hint means that a single `owner/*` entry in `repositories`, the write access list, covers a full GitHub organization. The second message is about reach:

```text
the bundle would hold access in more GitHub accounts, or to more repositories in one, than a bundle can
```

Either way, send a list that's within the repository limits. The Claude Tag API is in beta and open to Claude Enterprise organizations only.